Lena's document editor appears inside Claude, and she wants people to land in it already logged in. Claude passes no session to a website embedded in an MCP App, so she passes a token through the view, the app UI around her `<iframe>`.

On her server, a tool returns a short-lived, single-use token, with `_meta.ui.visibility` set to `["app"]`. The view's script calls it with `app.callServerTool()` and forwards the token by `postMessage`, targeting the site's exact origin. The site verifies that `event.origin` is `https://` followed by the connector's sandbox host, the `claudemcpcontent.com` subdomain serving the view. It then sends the token to the server, which exchanges it for a session only if the request's `Origin` header is the site's own origin.

`visibility` doesn't guarantee secrecy, because a client can still let the model call the tool.